Three invoices is the minimum record needed before a customer's payment behavior is scored, and the window examined is the last 12 months of QuickBooks payment history. When only one or two invoices exist, the customer is not rated on them and falls to `occasionally-late` by default. These limits belong to invoice-chase, the skill in Anthropic's Small Business plugin that uses a customer's score to choose the tone of reminder emails for overdue invoices.